**Leaving out the thinking field on an always-on model**

A Claude API request with no thinking field at all runs with adaptive thinking on a model whose thinking is always on. That omission is the repair for code that tries to shut thinking off: such models treat `thinking: {"type": "disabled"}` as invalid and respond with a 400 `invalid_request_error`, which points to the `adaptive` type and suggests setting `output_config.effort` to `low` to minimize thinking. The field to drop is named `thinking`, or `Thinking` for C# and Go SDK users.